Claude API OpenTelemetry export, which sends spans to an observability platform through a configured *destination*, has a three-item checklist. First, you need the admin role in a Claude Console organization, since adding or changing destinations takes admin; the developer role can view them. Second, you need an OTLP/HTTP endpoint that accepts protobuf encoding at an HTTPS URL on port 443. Third, you need credentials for that endpoint, for example an API key.